**Regular expressions holding up an auction catalogue**

Every night an auction house has Claude turn consignment notes into lot records, and a growing pile of regular expressions strips code fences and repairs missing braces before the JSON parser runs. Some records still fail.

Structured outputs in the Claude API address invalid and unparseable output directly. The developer supplies a JSON schema for a lot, Claude's response is held to it, and a response that finishes normally is valid and parseable. Nothing new goes into the tool list. Structured outputs extend the Messages API itself: `output_config.format` shapes the response, and `strict: true` tightens validation of tool parameters.

The guarantee covers normal finishes only. With `stop_reason: "refusal"` the output may not match the schema, and with `stop_reason: "max_tokens"` it may be incomplete, in which case `max_tokens` should be raised. The nightly job should check `stop_reason` before parsing.